Interceptors are a planned new primitive for the Model Context Protocol (MCP), described in the Interceptors Working Group's initial charter of 2026-04-21. They come in two types. Validators inspect a context operation and return a pass/fail decision. Mutators transform context payloads. The charter listed the defining proposal, SEP-1763, as a Draft, so both types were planned work rather than an accepted part of MCP on that date.